**Can the engineering team set the pass/fail bar for our Claude ticket classifier alone, or does anyone else need a say?**

Bring in the support team. Success criteria for support ticket routing with Claude should be agreed with them, and each criterion needs a measurable benchmark, threshold, or goal.

Seven criteria are standard when an LLM does the routing:

- Classification consistency: similar tickets get classified alike over time.
- Adaptation speed: how fast new categories or ticket patterns are handled well.
- Multilingual handling: routing accuracy across languages.
- Edge case handling: performance on unusual or complex tickets.
- Bias mitigation: fairness across customer demographics.
- Prompt efficiency: accuracy with minimal context.
- Explainability score: quality and relevance of the explanations given for routing decisions.